**Worked example: finding and reading the OpenTelemetry spans for a session event**

A Go application uses the Anthropic SDK method `client.Beta.Sessions.Events.Send()` to send session events to the Claude API. A developer wants to find that call in the traces.

*Step 1: derive the name.* Request spans are named after the API method. The developer takes the method's path in the API reference, leaves out `beta`, replaces slashes with dots and adds the prefix `anthropic.`. The result is `anthropic.sessions.events.send`. The PHP form `$client->beta->sessions->events->send()` leads to the same name.

*Step 2: confirm the request.* The application logged the `request-id` response header, so the developer matches it against `anthropic.request.id`. The span also has `http.request.method` and `http.route`. A route keeps placeholders for path parameters, in the style of `/v1/sessions/{session_id}`. The integer `http.response.status_code` gives the final response's status, or for a stream the status sent with the headers. It is absent if there was no response.

*Step 3: check where it went.* `server.address` names the host, for example `api.anthropic.com`. `server.port` gives the URL's port or the scheme's default, `url.scheme` gives a value such as `https`, and `url.path` and `url.full` complete the picture. `url.query` appears only when the request has query parameters that the endpoint defines. Had the request gone through a cloud platform such as Claude Platform on AWS, the span emitted by the API would lack `server.address`, `server.port` and `url.full`.

*Step 4: read the outcome.* A status of `OK` means completion and `ERROR` means failure. Unset means the step stopped without either, for example after a `user.interrupt` event.